**Q: If the history gives nothing to go on, why doesn't the claude-for-manufacturing NCR just call it a first occurrence?**

Because that would claim more than anyone knows. The plugin's nonconformance report (NCR) contract makes `no_searchable_history` a distinct value from `first_occurrence` in its `recurrence` enum, and it says the split is on purpose. It cites the shared file `absent-is-not-zero.md` for the principle: silence reads as "no recurrence," which is a much stronger claim than the evidence supports. A separate value lets the `root-cause-capa` skill, which consumes the NCR, tell a missing history apart from a problem that is new.